**Q: Does the wording of a custom skill matter much? I run a small shop and I don't talk like an accountant.**

According to the gotchas file of the build-agent skill in Anthropic's Small Business plugin, it matters a good deal. The file warns Claude against generic business language, because a skill written in vocabulary the owner doesn't use feels like it belongs to someone else. The owner then won't trust it to run unattended, which was the whole point of building it.

The file's bad example reads:

```
Reconcile revenue recognition variances against booked commitments.
```

The preferred plain version reads:

```
Match the carrier file against what's booked and flag anything off by more
than USD 5.
```